**Briefing: time and scale for a Code Modernization run**

The Code Modernization plugin (`code-modernization` in the `claude-plugins-official` marketplace for Claude Code) carries out its steps through agents. An agent is a separate Claude worker that takes one job, such as reading one module or checking one rule, and reports back. The heavy steps start many agents at the same time.

The plugin's README gives these rough durations for systems of tens of thousands of lines:

| Step | Rough time in minutes |
| --- | --- |
| preflight | 3 to 4 |
| assess | 5 to 8 |
| map | 5 to 15 |
| extract-rules | 5 to 15 |
| brief | about 5 |
| building one module | 15 to 30 |
| uplift pilot | about 15 |

Two entries need explanation. The brief is the written plan, laid out phase by phase, and no command builds anything until the user has approved it. A pilot is the first small unit built end to end, so that its lessons are written down before the remaining work is attempted. An uplift is a move to a newer version of the same technology.

The heaviest step is `extract-rules`, which started between 50 and 200 agents in the plugin's test runs. Every step that fans out announces how many agents it will start, and `extract-rules` asks before a big run.

For systems in the millions of lines, the README advises working on one module or unit at a time. It also warns about the size index that `assess` produces: the index is a relative measure for ranking systems against each other, and it is never a schedule or a cost.